**What is the Claude API, and what address do I call?**

*I'm new to this and have only chatted with Claude. What does "the API" let me do, and where does it live?*

The Claude API is a RESTful API, which means your program calls it with ordinary HTTP requests. Its base address is `https://api.anthropic.com`. Through it, your own code can use two things: Claude models and Claude Managed Agents. A simple use is sending messages to Claude from your application with the Messages API, at `POST /v1/messages`. Another is running agent sessions in managed cloud sandboxes, which the Sessions API handles. The Sessions API is in beta, as are the related Agents API and Environments API.